A bookshop chain keeps separate test and live accounts with its point-of-sale provider. Its Claude agents sign in under one organization, so the provider cannot tell which account a token should cover.

Workload authorization grants in Claude Managed Agents (beta, available by request) handle this with `aud_tenant`. A grant is the JWT that Anthropic sends the provider's authorization server to identify an agent. When customers can have several accounts, the provider gives each account an identifier, such as `acme-prod`, and the customer sets it as `aud_tenant`.

A server that uses `aud_tenant` then follows three rules. It rejects any grant that lacks the value. It confirms that the named account belongs to the customer identified by `iss`, the customer's issuer URL. It issues the access token for that account.